`group_project_shares_revoked` is a Claude Compliance API activity type meaning that an RBAC (role-based access control) group's project shares in one organization were revoked in bulk. Its required `group_id` is the tagged ID of the group. The required `revoked_count` number gives how many distinct projects had their share with this group revoked, and the optional `claude_project_ids` array lists the tagged IDs of those projects.

```
GET /v1/compliance/activities?activity_types[]=group_project_shares_revoked
```